`block.type` identifies the kind of each entry in `message.content` in the Anthropic Ruby SDK, and it returns a Symbol. The entries are polymorphic objects such as TextBlock, ThinkingBlock and ToolUseBlock. Test against `:text`, never the String `"text"`. The check has to come before `.text`, since that method raises `NoMethodError` on any entry that isn't a TextBlock.

```ruby
message.content.each { |block| puts block.text if block.type == :text }
```